**I supervise a clinic. What will a student's internal status from the legal-clinic plugin show me?**

Internal mode of the `status` skill in Anthropic's legal-clinic plugin (anthropics/claude-for-legal) is written for you, the supervising professor. It covers the procedural posture, meaning where the case is in its life, then what has been done since the last check-in, upcoming deadlines and hearings, issues that need your input, and the student's assessment of how things are going. Upcoming items appear in a table:

```markdown
| Date | What | Action needed by |
|---|---|---|
| [date] | [deadline/hearing] | [date] |
```

Students produce it with `/legal-clinic:status internal`.